After a Claude Managed Agents session has been created, the application needs a way to hear back from the agent as it works. Streaming is the main answer, and the endpoint for it is `GET /v1/sessions/{id}/events/stream`. Developers are better served by the SDK than by writing their own HTTP handling, partly because the timeouts in Python's `requests` and `httpx` libraries are per-chunk and do not cap total time. The SDK methods to prefer are `sessions.events.stream()` and `sessions.events.list()`.